**`set --` in the MCP tunnel release check**

`set --` loads two cosign options into `"$@"` so that both checks on a Claude Enterprise MCP tunnel release reuse them. The script runs in a subshell, in bash or zsh, with cosign 3 or later. Replace the placeholders with digests from the MCP tunnel releases page.

```bash
(
  set -- \
    --certificate-identity-regexp '^https://github\.com/anthropics/(mcp-gateway|tunnel)/\.github/workflows/publish\.yml@refs/heads/main$' \
    --certificate-oidc-issuer https://token.actions.githubusercontent.com
  for REF in \
    us-docker.pkg.dev/anthropic-public-registry/charts/tunnel@<chart-digest> \
    us-docker.pkg.dev/anthropic-public-registry/images/tunnel-gateway@<gateway-digest> \
    us-docker.pkg.dev/anthropic-public-registry/images/tunnel-client@<client-digest>
  do
    cosign verify "$@" "$REF" > /dev/null &&
      cosign verify-attestation --type slsaprovenance1 "$@" "$REF" > /dev/null &&
      echo "Verified $REF" || exit 1
  done
)
```